# Sign-in options for a custom connector in Claude

A custom connector links Claude to a remote Model Context Protocol (MCP) server that isn't in the Connectors Directory. You create one in the **Add custom connector** dialog, where you first give the HTTPS address at which the server accepts MCP requests, such as `https://mcp.example.com/mcp`. The dialog exists in more than one form, and the forms label some settings differently, so one option may appear under either of two names.

The sign-in setting decides how people connect to the server. There are five options.

**OAuth**, called **Sign in now** in some forms, requires every user to complete the server's OAuth flow before using the connector.

**Sign in when needed** delays that step. Claude connects with no credentials and prompts a user to sign in when the server asks. In a form that doesn't list it as a choice, pick **OAuth** and switch it on from the three-dot menu under **Other options**.

**API key** uses one key for everybody. Claude stores the key you enter as the connector's credential, and all users of the connector share it. Where the dialog has no **API key** option, select **No sign-in** and put the key under **Request headers**.

**No sign-in** means that anyone with access to the server URL can use the connector.

**Auto-connect**, which appears only where the dialog offers it, lets members connect without signing in themselves. You set it up after the connector has been added.

Custom connectors reach unverified services, and Claude can access those services and perform actions in them, so review the security and privacy guidance before you add one.